**How much custom data fits on a Claude API user profile, and what is the `name` for?**

Custom data goes in `metadata`, a map of arbitrary key-value pairs on the beta `BetaUserProfile` object. It holds at most 16 pairs, with keys up to 64 characters and values up to 512 characters.

The `name` field carries the real-world name of the entity the profile represents, whether a company or an individual. When the profile's `access_type` is `passthrough`, meaning it identifies a company your platform resells Claude access to, `name` is that company's name. It stays `null` until your platform supplies one. In a response from `POST /v1/user_profiles`, the two fields can look like this:

```json
"metadata": {},
"name": "Example User"
```